**Q: `ttlMs: 0` on an MCP tools list means "no expiry, cache forever", right?**

It means the opposite. In the Model Context Protocol (MCP) 2026-07-28 schema, `ttlMs` is the server's caching hint, in milliseconds, on a `ListToolsResult` (the result of `tools/list`). Its value is read in two ways:

- **Zero:** the response SHOULD be considered immediately stale, and the client MAY re-fetch every time the result is needed.
- **Positive:** the client SHOULD consider the result fresh for that many milliseconds after receiving the response.

The clock for a positive value starts when the client receives the response. A result with `"ttlMs": 300000`, for example, counts as fresh for 300,000 milliseconds from that moment, whereas a result with `"ttlMs": 0` counts as stale as soon as it arrives.